**Where a missing overnight export is announced**

A reader of the morning production report needs to learn early that last night's export never arrived, but safety comes first on the page. The notice therefore sits at the top of the report, immediately below any safety block, and no remark about how old the data is may appear above a safety-flagged record. To know whether the export landed, Claude consults the data quality report from the `data-consolidate` skill and each row's `as_of`. This ordering is set by step 1 of the `daily-production-report` skill in the Claude for Manufacturing plugin.